Where does the agent actually execute? That question separates Anthropic's two agent products. If it runs inside a process you start and operate yourself, you are using the Claude Agent SDK. If Anthropic's infrastructure hosts it, you are using Claude Managed Agents (beta). A developer who switches from the first to the second keeps thinking in terms of agents, tools, and sessions. The bulk of the migration consists of finding the API-side counterpart for the configuration objects that the SDK code used.